**Standard Contractual Clauses (SCCs)**

Standard Contractual Clauses, abbreviated SCCs, are included in legal agreements between Anthropic and its partners to ensure that the appropriate data protection standards are in place. They are one of the two ways, along with adequacy decisions, in which Anthropic protects data transferred outside the European Economic Area (EEA) or the UK for consumer products such as Claude Free, Pro and Max, including Claude Code used from accounts on those plans.